Scanning a box of old letters into searchable text takes a town archive's `transcribe_box` tool about twelve minutes. The developer wants Claude to keep cataloging photographs in the meantime, but the calls keep arriving from scripts that Claude writes, and those can't be put off.

Async tools on the Claude Messages API fit the goal. The application answers a slow call with a `tool_result` whose `status` is `"running"` and sends a second `tool_result` for that call later. The condition is that Claude must make the call directly. A call made by Claude's code through programmatic tool calling can't be async.

The fix is in the definition of `transcribe_box`:

```json
"allowed_callers": ["direct"]
```

Removing `allowed_callers` from the definition has the same effect. Claude then calls the tool directly, and the call can be deferred. The request must also declare the wait tool in `tools`.